`claude_chat_id` and `created_at` belong to `ArtifactRetrieveResponse`, the object in which the Claude Compliance API returns artifact version metadata. `claude_chat_id` is a string that identifies the chat the artifact belongs to. `created_at` is also a string, in date-time format, and it holds the creation timestamp of the artifact version.

```
claude_chat_id: string
created_at: string
```